Reading the same local session twice through the Claude Compliance API yields matching identifiers for retained turns, even if older turns dropped out of the organization's retention period between the reads. The placeholder that replaces aged-out turns (`reason: "retention_elapsed"`) behaves differently: it never shares an identifier with a retained turn, and it receives a new one only when more turns pass the boundary. In responses from `GET /v1/compliance/apps/sessions/local/{local_session_id}/messages`, these identifiers are in each message's `id` field and begin with `clsm_`.